# Review: a draft agenda for an MCP working group

This review checks a draft agenda against the Model Context Protocol (MCP) Antitrust Policy. A working group session counts as a Project Meeting, which means a project-related or sponsored meeting, conference call, or other forum.

```
1. Technical discussion of the proposed specification
2. Roundtable: each company's product launch dates and target customers
3. Comparison of member development costs and market shares
4. Proposal for common license terms
5. Open floor, no minutes
```

**Item 1: keep.** The project may establish specifications, provided the talk stays clear of the prohibited subjects.

**Item 2: remove.** Participants must not, in fact or appearance, discuss individual companies' plans for the design, characteristics, production, distribution, marketing, or introduction dates of particular products. Proposed territories and customers fall under the same ban, and confidential or otherwise sensitive business plans or strategy are prohibited as well.

**Item 3: remove.** A single company's current or projected cost to procure, develop, or manufacture any product is off limits. Its market share is also off limits, whether for one product or for all products.

**Item 4: remove.** The MCP project shall not promote standardization of commercial terms, and terms for license and sale are the policy's own examples of such terms.

**Item 5: rewrite.** In all Project Meetings, participants must adhere to prepared agendas. They must also insist that minutes be prepared, be distributed to all participants, and accurately reflect what took place. List the intended topics in advance and record them in the minutes.

An attendee who has an antitrust question related to the meeting must consult their own counsel.